**We reach Claude through a cloud provider. Can that Rust client create Managed Agents?**

*Our service builds its client from the `platforms` module of the Rust `anthropic` crate. I'd like to add an agent without changing how we connect.*

That depends on which platform client you use. Among the crate's cloud platform clients, only two expose the Managed Agents beta methods under `client.beta()`: `platforms::aws` and `platforms::google_cloud`. If your service already uses one of those, calls such as `client.beta().agents().create(params)` are available on it. Any other cloud platform client in the crate does not have these methods, so you can't create environments or agents through it. Check which module your client comes from before planning the work.